**Is the 4D framework only for big projects? I can't picture stopping to think through four labels every time I use AI at school.**

It is meant for daily work too. Claude Academy's AI Fluency for K-12 Educators course teaches that the full 4D workflow (Delegation, Description, Discernment, and Diligence) can be applied to the work an educator does every day. On your second worry, the course says the 4Ds become invisible when they are used well. The aim of the lesson "Tying it all together" is that the four competencies stop feeling like a framework you are following and come to feel like how you work. Its reflection questions ask where the process already felt natural and where it still took effort.